**Q: Does Claude calculate the IRR and multiples in the alts brief itself?**

It does not. The `/alts-brief` skill in Anthropic's Claude for Financial Advisors plugin follows the rule "pass through, never recalculate" for performance metrics. IRR (internal rate of return), TVPI (total value to paid-in), DPI (distributions to paid-in) and RVPI (residual value to paid-in) are reported as the alts platform computed them, and the platform is cited on the numbers. Claude is allowed to narrate and rank the metrics, for example by identifying the best and worst performers or separating early funds from mature ones. The skill forbids recomputing a metric and forbids deriving one that the platform did not return.